**Advisor tool nudge loop (Python SDK, beta)**

The nudge loop runs a `claude-haiku-5-5` executor with a `claude-opus-5-6` advisor, the stronger model it can consult. It re-sends on `pause_turn`, exits on any other stop except `tool_use`, and reminds the executor once if the advisor is uncalled. `run_your_tools` is your dispatch returning `tool_result` blocks; `NUDGE_TEXT` is the reminder string.

```python
NUDGE_TURN = 2
MAX_TURNS = 10
tools = [{"type": "advisor_20260301", "name": "advisor", "model": "claude-opus-5-6"}]  # plus your tools
advisor_called = False

for turn in range(1, MAX_TURNS + 1):
    response = client.beta.messages.create(
        model="claude-haiku-5-5",
        max_tokens=4096,
        betas=["advisor-tool-2026-03-01"],
        tools=tools,
        messages=messages,
    )
    messages.append({"role": "assistant", "content": response.content})
    advisor_called = advisor_called or any(
        block.type == "server_tool_use" and block.name == "advisor"
        for block in response.content
    )
    if response.stop_reason == "pause_turn":
        continue
    if response.stop_reason != "tool_use":
        break
    results = run_your_tools(response.content)
    if results:
        messages.append({"role": "user", "content": results})
    if turn == NUDGE_TURN - 1 and not advisor_called:
        messages.append({"role": "user", "content": NUDGE_TEXT})
```